Greenhouse growers ask a monitoring app which beds ran dry last week, and Claude answers by calling a sensor-reading tool for one bed after another. The developer would prefer Claude to drive those calls from code. That is programmatic tool calling on the Claude API, used through `/v1/messages` with the `code_execution` tool.

The feature is built on code execution containers, so it has their storage behavior: container data is retained for up to 30 days. As a result, programmatic tool calling is not eligible for zero data retention (ZDR), whether Legacy ZDR or the beta Enterprise Frontier Safeguards (EFS) ZDR, and it is not eligible for HIPAA readiness. An organization under ZDR should not count on the API to block such a request; the data that the feature handles falls outside the arrangement.